# Briefing for the team that runs a gateway in front of Claude Sonnet 5.6

A gateway is a service that forwards an organization's requests to Claude and relays the responses. Four Claude Sonnet 5.6 behaviors touch that layer. Three of them concern structured outputs and strict tool use, the features that hold JSON responses and tool calls to a schema.

**Injected defaults.** If the gateway adds `temperature`, `top_p` or `top_k` to outgoing bodies, stop doing so for `claude-sonnet-5-6`. Any of the three produces a 400 error, even at its default value. The API version changes the rule: before `2026-10-21`, the error appears only for a non-default value or for `temperature` combined with `top_p`. Callers migrating from Claude Sonnet 4.6, Sonnet 4.5, Sonnet 4 or Haiku 4.5 should remove the fields and steer the model through the prompt.

**Idle timers.** A streamed structured output or strict tool call from Claude Sonnet 5.6 comes in larger pieces, with silences of up to 30 seconds between events. Raise any short idle timeout so that it outlasts such a gap.

**Partial tool calls.** A tool call in one of these streams is unfinished if it has no `content_block_stop` event. Drop it: it must not be executed, and it must not return to the API in the conversation history. The stream that carried it can end with an `error` event, so whatever consumes the stream has to expect one.

**Schema failures by platform.** In rare cases a response doesn't match its schema.

| Platform | What arrives |
|---|---|
| Claude API | The response can carry the stop reason `schema_enforcement_failed` |
| Amazon Bedrock | An error |

Discard a response with that stop reason and retry only a limited number of times. The earlier Sonnet and Haiku models that callers migrate from never return this value, so code that lists known stop reasons needs a new entry.